A custom tool call that was denied in a Claude Managed Agents session can still be executed if an outdated SDK is handling tool execution. The risk lies in older versions of the helper that runs custom tools for you, the session tool runner (`client.beta.sessions.events.toolRunner` in TypeScript). Keeping `@anthropic-ai/sdk` on its latest release is the precaution to take whenever that runner is in use.